**Anthropic SDK for Rust 0.4.0: Admin API keys and Academy enrollments**

Version 0.4.0 of the Anthropic SDK for Rust, released on 2026-12-21, changed the API surface in both directions. It removed the endpoint that deletes Admin API keys, so that call is absent from the SDK from this version on. It also added support for Academy enrollments, which earlier versions of the Rust SDK did not include.